**Different MCP servers per helper, and do they remember earlier requests?**

*Two questions on Claude Managed Agents multiagent sessions. Can my data-extraction helper have its own MCP server and skills? And if the coordinator calls it twice, is call two a cold start?*

Yes to the first, no to the second. Each subagent runs in a thread, a context-isolated event stream, and that thread's model, system prompt, tools, MCP servers and skills all come from the subagent's own config. Put the MCP server and skills on the extraction agent when you define it, and its thread uses them.

Threads are also persistent. When the coordinator sends a follow-up to a subagent it called earlier, the subagent still holds its prior turns, so a request like "now recheck the third record" builds on the work already done. Managed Agents is a beta feature.